The build-connector skill in Anthropic's Small Business plugin warns of a scheduled export, a file that a tool emails or drops at regular intervals, that "the failure mode is quiet." If the export stops arriving, nothing throws an error and the data simply goes stale. The skill therefore tells Claude to build in a check that says so loudly when no file has arrived in longer than the expected interval.